A Claude Platform OAuth app that uses Linked billing supports several management actions by its developer. Test users can be added to the app, and the app can be published. The developer can also change the app or delete it. All of this falls under Claude Platform OAuth's status as a Beta Service: it is prerelease software provided under the developer's agreement with Anthropic, it might not be suitable for production use, and its endpoints, parameters, and behavior can change while the beta lasts.